**Fast mode pricing for Claude Fable 5.2**

Fast mode for Claude Fable 5.2 costs $16 per million input tokens and $80 per million output tokens. Input tokens are the units of text sent to the model, and output tokens are those it generates. Anthropic gave these prices on November 9, 2026, when it announced Fast mode for Fable 5.2 as a faster setup of the same model with up to 2.5 times the output speed.